**Nightly job loops over thousands of records, and partway through Claude in Microsoft Foundry replies `429 Too Many Requests`. Do I email Anthropic for more capacity?**

For Foundry, a higher limit is requested on the Azure side, through the Azure portal or Azure support. The `429` status tells you that the job went over your rate limit, and there are two remedies. In the application, add retry logic with exponential backoff, meaning each retry waits longer than the one before. Separately, consider asking for a rate limit increase through those Azure channels. Foundry responses lack Anthropic's standard rate limit headers, such as `anthropic-ratelimit-tokens-reset`, so your retry timing can't be based on them.